An interactive fiction studio runs story sessions that last for hours and leans on prompt caching to reuse a long world description. The writers would like Claude to work harder in climactic scenes and go lighter elsewhere, but the studio's model lacks per-message effort, the Claude Messages API option that changes level through a `system` message and keeps the cache. The remaining control is the top-level `output_config.effort`, which sets how many tokens Claude spends on the request. Because it shapes the rendered prompt, altering it between requests can invalidate cached prefixes. For this studio the right approach is to choose one level when the session opens and send it unchanged every turn. In the Python SDK that means storing, say, `{"effort": "medium"}` with the session and passing it as `output_config` on each call.